Claude Cowork, Anthropic's product for letting Claude complete tasks autonomously, produces work that is reusable by default, according to Nick Benyo, a Software Engineer at Jamf. In a customer Q&A with Anthropic he put it this way: "You’re not writing a one-off script, you’re building a tool anyone on the team can pick up and run." He applied this to anything built in Cowork.